A platform lead at a logistics company already starts Claude Code through an in-house wrapper program, and she wants the coding sessions that engineers open in the desktop app to start the same way. Her fleet mixes Macs, Linux workstations and Windows laptops.

Claude Desktop on 3P can start its Code sessions through that same program, which is called a corporate launcher. This works for sessions that run on a macOS or Linux device, and for sessions on a macOS or Linux host reached over SSH.

Three kinds of session start without a launcher: those on a Windows device itself, those in WSL, and those on a Windows host over SSH. Her Windows engineers go through the launcher only when they connect over SSH to a macOS or Linux host, with the launcher turned on in Claude Desktop and named on that host.